The check-in that followed the `diagnostics` change in the as-tool example run of anthropics/single-agent-loop-kit (2026-10-09) did not settle on keep, fix or revert. It proposed four more reps of tasks t01 and t10 on both variants, 16 conversations in all, as the way to decide, and the person chose that option. Afterwards the person kept the change, which stays on its branch. The other three items on the worklist were not started.